Linking is the setup step that, on some cloud platforms, connects an account or project to the organization that creates your user profiles. Claude Platform on AWS and Claude Models on Google Cloud (Anthropic managed) need no such step, under one condition: you create the user profiles in your organization on the platform you are calling. When a different organization created the profiles, this exemption does not cover them.